**Beginner here. After refusal handling, how can I tell which Claude model actually answered? And which models does Anthropic's fallback credit recovery example pair up?**

Read `response.model`. Anthropic's Python example sends the original request to `claude-opus-5-5` and every retry to `claude-opus-4-8`, assigning each result to the same variable. A shortened version with one retry:

```python
response = send("claude-opus-5-5", messages)
details = response.stop_details
if details and details.type == "refusal" and details.fallback_credit_token:
    response = send("claude-opus-4-8", messages, details.fallback_credit_token)
print(response.model)
```

`send` wraps `client.beta.messages.create`, passing the token as `fallback_credit_token` along with `betas=["fallback-credit-2026-07-01"]`. The printed value shows which model produced the final answer. Fallback credit is in beta, and it bills a retry that carries the refusal's token at cache read prices. The full example also steps down to simpler retries after a 400 error.